**Q: To grade a 7th grade ELA lesson plan with the k12-teacher-skills rubrics, I need two files, the shared one and the ELA one. Correct?**

Correct. In the `evals` directory of the GitHub repository anthropics/k12-teacher-skills, the folder `k12-lesson-plan-creation/rubrics/` holds `shared.csv`, which contains the core criteria for all lessons, and four subject-specific files: `math.csv`, `ela.csv`, `science.csv` and `social_studies.csv`. For lesson plan generation you apply `shared.csv` first and then layer in the file for the relevant subject. The subject-specific criteria extend the shared set, so they are added to it and do not replace it. A 7th grade ELA lesson is therefore scored against `shared.csv` plus `ela.csv`. Following the same rule, a science lesson uses `shared.csv` plus `science.csv`.